**Responding to an invalid MCP cursor**

A Model Context Protocol (MCP) server handling `tools/list`, `prompts/list`, `resources/list` or `resources/templates/list` may receive a cursor, the token that marks a position in a paginated result set, that turns out to be invalid. According to specification version 2026-07-28, the outcome SHOULD be an error. The error to use is Invalid params, whose numeric code is -32602.